**I'm tracing how the `ant beta:sessions connect --web` browser page talks to the CLI. My guess is that the protocol is split across two Go files under `internal/sessions/web/`. Is that correct?**

Yes. In the anthropics/anthropic-cli repository, the browser viewer `viewer.html.gz` expects three things from the `ant` CLI process: the injected config, the SSE (server-sent events) frames, and the send bodies. Together they form the wire protocol, and two files implement it. `internal/sessions/web/server.go` covers both the config and the send bodies, while `internal/sessions/web/hub.go` covers the SSE frames.

Because the viewer is a prebuilt build of the Console session viewer whose source is not in that repository, these two files are where you can read the protocol in code.